A junior engineer named Tomás is reviewing a teammate's Zoom app configuration and sees long permission strings full of colons. He wants to understand each one at a glance instead of looking every one up.

The granular scopes reference in the Zoom plugin, part of Anthropic's knowledge-work-plugins repository, shows a steady pattern in its Conference Room Connector (CRC) and Contact Center address book tables. A granular OAuth scope there has four parts divided by colons: a product prefix, an action, a resource and a level.

```
crc:read:room:admin
contact_center:write:address_book:admin
```

In the first line, `crc` is the product prefix, `read` is the action, `room` is the resource and `admin` is the level. The second line breaks down as `contact_center`, `write`, `address_book` and `admin`. Tomás can split any scope from those tables the same way.